**Decision guide: which BlackRock Advisor Center skill handles the request?**

The BlackRock Advisor Center plugin for Claude divides work among named skills. These questions separate four of them, including two that both deal with tax topics.

**Is the request about capital gains distribution exposure for something already saved?** If the subject is a saved portfolio, household or model, the match is `tax-and-capital-gains-analysis`. It draws on Advisor Center analytics and returns one section inline in the chat, which includes estimate status and distribution cut-offs.

**Is the request to open the tax evaluator or run a tax analysis?** Those requests are listed under a different skill, `ac360-capability-router`. The router handles Advisor Center workflow requests that belong in the web experience.

**Does the advisor need something to measure a portfolio against?** Choosing or confirming a benchmark subject for portfolio comparison is the job of `guided-benchmark-selection`. Typical triggers are asking what benchmark fits, asking for a comparison with a model or index, and asking to set a benchmark.

**Is the question about a flagged fund or about opportunities?** A request to explain why a fund is flagged, or to show opportunities, goes to `portfolio-observations-and-opportunities`. That skill reviews the portfolio opportunity checks that have been returned, along with fund-health details, Funds to Explore and approved follow-up links.

**Can nothing loaded complete it?** When an Advisor Center workflow request cannot be completed by another loaded skill or by a direct tool, `ac360-capability-router` is again the skill that routes it.